**Same `.worktreeinclude`, different results on an older Claude Code install?**

My teammate's worktrees get the files matched by `**/.claude/skills/*.md` from our fully gitignored `.claude/` directory, and mine don't. I haven't updated in a while. Could the version explain it?

It could. `.worktreeinclude` lists the gitignored files Claude Code copies into new worktrees, and its handling of `**/` patterns changed in v2.1.239. Earlier versions copied files out of a wholly ignored directory for such a pattern in just one case: the directory itself had to match the pattern.

From v2.1.239, a second case also qualifies, where the first name after `**/` is one of the names in the directory's path. Your pattern's first name is `.claude`, so it qualifies under the newer rule.